**Q: Our tests only hit the public interface. Can they serve as the "judge" that the code-migration skill in Anthropic's Claude Code Migration Kit requires?**

Yes. In the code-migration skill, a judge is something that runs against both the old and the new code through the public surface. An existing test suite that is public-surface, or one already written in a third language, is the judge, and it is carried forward to Step 6 (match behavior). Claude confirms this after feasibility is signed off and before Step 1. The skill is firm on the point: "Never start Step 1 without a judge — there's no exit condition without one."